**The `claude_plugin_updated` activity type**

`claude_plugin_updated` is an activity type in the Claude Compliance API activity feed, which is returned by `GET /v1/compliance/activities`. An activity of this type records that a plugin was updated. Its response object, `ClaudePluginUpdated`, can carry `plugin_id` and `plugin_name`. Both are optional strings that may be null, so code that reads the feed should not assume that either one is present.

```
GET /v1/compliance/activities?activity_types[]=claude_plugin_updated
```